Subtitles were supposed to be rewritten by the time the script finished, but a film archive's developer finds them untouched. The script watching the agent exited normally after a few messages.

The `ant` CLI's shell loop for Managed Agents sessions (`ant` 2.14.1 or later, with `jq`) leaves on this branch:

```sh
session.status_idle|session.status_terminated) break ;;
```

It stops at the first `session.status_idle`, and idle does not always mean finished. When the event has `stop_reason.type: requires_action`, the session is waiting on the user, for example on a tool call paused for approval. Attaching a terminal lets the developer answer it:

```sh
ant beta:sessions connect "$SID"
```

With `$SID` as the session ID, the command loads the transcript and shows **Allow tool call?** with the choices **Yes**, **No** and **No, and tell the agent why**. It needs an interactive terminal, except with `--web`.